# Three clocks on an MCP tool call in Claude Code

When Claude Code calls a tool on a Model Context Protocol (MCP) server, separate limits govern the total duration, the silent stretches, and the wait for a first response. All of them are set in milliseconds.

## Total duration

The environment variable `MCP_TOOL_TIMEOUT` limits how long a call can run across servers. Left unset, the limit is about 28 hours. A single server can have its own limit through a `timeout` field of at least 1000 in its configuration entry. That field takes precedence over `MCP_TOOL_TIMEOUT` and caps the entire call, so progress reports from the server don't extend it.

## Idle time

A call is idle when the server sends neither a response nor progress. The default allowance depends on the kind of server:

| Server kind | Idle call fails after |
|---|---|
| stdio | 30 minutes |
| HTTP, SSE, WebSocket, claude.ai connector | Five minutes |
| IDE, SDK in-process | No idle limit |

`CLAUDE_CODE_MCP_TOOL_IDLE_TIMEOUT` changes the allowance, and `0` removes it. A server whose `timeout` is longer than the idle limit may also stay idle for as long as that `timeout`.

## Time to start responding

HTTP, SSE, and claude.ai connector servers get 60 seconds by default to begin responding to each request. Raising `MCP_TIMEOUT` or the server's `timeout` above `60000` gives them longer:

```bash
MCP_TIMEOUT=120000 claude
```

The per-server `timeout` therefore touches all three clocks: it sets the overall cap, it can lengthen the idle allowance, and above `60000` it extends the wait for an HTTP, SSE, or connector server's first response.